The Claude Console IP allowlist, in beta as of November 5, 2026, takes IPv4 addresses, IPv6 addresses and CIDR ranges. A CIDR range is a notation that describes a block of addresses in a single entry. Anthropic caps the list at 1,000 per organization. Requests to covered services from addresses that are not on the list are refused.